A freelance bookkeeper pays for a Claude subscription and runs Ubuntu at home. Before installing anything, she wonders whether the features in the new Linux app are reserved for some particular tier or whether her existing plan covers them.

According to Anthropic's announcement of the Claude Desktop Linux beta, dated June 30, 2026, chat, Claude Cowork, and Claude Code are available on all paid plans. Claude Desktop is the app that holds those three together, and the announcement did not single out any one paid tier. Since her plan is a paid one, it falls under that statement. What remains is the technical fit: the app runs on Ubuntu and Debian, on x64 and arm64. She can add Anthropic's apt repository and run `sudo apt install claude-desktop` to begin.